**`aws-external-anthropic.$AWS_REGION.api.aws` for Create External Storage**

`https://aws-external-anthropic.$AWS_REGION.api.aws/v1/organizations/external_storage` is the address of the beta Create External Storage endpoint on Claude Platform on AWS, replacing `api.anthropic.com`. The call registers a bucket in the organization's own cloud account. Its JSON body and its version and beta headers match those of a direct Claude API request, while authentication uses AWS SigV4:

```bash
curl https://aws-external-anthropic.$AWS_REGION.api.aws/v1/organizations/external_storage \
    -H 'Content-Type: application/json' \
    -H 'anthropic-version: 2026-10-21' \
    -H 'anthropic-beta: efs-2026-10-01' \
    --aws-sigv4 "aws:amz:$AWS_REGION:aws-external-anthropic" \
    --user "$AWS_ACCESS_KEY_ID:$AWS_SECRET_ACCESS_KEY" \
    -H "x-amz-security-token: $AWS_SESSION_TOKEN" \
    -H "anthropic-workspace-id: $ANTHROPIC_AWS_WORKSPACE_ID" \
    -d '{"provider_config": {"account_id": "111122223333", "bucket_name": "acme-safety-retention", "region": "us-east-1", "type": "aws"}, "user_profile_id": "uprof_01SDCCSbTxrXDpWc1phhtcfK"}'
```